Finding operational risks, judging how serious they are and planning how to reduce them, in a systematic way, is the job of one skill in Anthropic's Operations plugin. The plugin is published in the anthropics/knowledge-work-plugins repository on GitHub and helps with work such as vendor management, change management and capacity planning. The skill that handles risk is named `risk-assessment`, and its instructions live at `operations/skills/risk-assessment/SKILL.md`.